**Question:** We're on a Team plan. I assumed policy limits like remote control restrictions only reached Enterprise users in Claude Code. Also, can bypass mode be hidden for our VS Code users?

**Answer:** The Enterprise-only assumption stopped holding with Claude Code 2.1.69 (March 5, 2026). That version extended policy limit fetching, for example remote control restrictions, to Team plan users signed in through OAuth.

As for VS Code, the same release made the permission mode picker respect `permissions.disableBypassPermissionsMode` from the effective Claude Code settings, managed/policy settings included. When that setting is `disable`, bypass permissions mode is hidden from the picker.